**`MAX_TOTAL_SUBTASKS` slices, `MAX_CONCURRENT` sizes the pool**

`MAX_TOTAL_SUBTASKS` and `MAX_CONCURRENT` act at different lines of `run_workflow`, the fan-out handler in Anthropic's Python orchestration mode example for the Claude API (`claude-opus-5-6`):

```python
subtasks = all_subtasks[:MAX_TOTAL_SUBTASKS]
dropped = len(all_subtasks) - len(subtasks)
```

```python
with concurrent.futures.ThreadPoolExecutor(max_workers=MAX_CONCURRENT) as pool:
```

The first truncates what the model queued in one Workflow call. The second, set to 10, bounds how many subagents run simultaneously; the sequential PHP port ignores it. If anything was cut, the result starts with "(note: N subtasks beyond MAX_TOTAL_SUBTASKS=... were not run; rerun them in a follow-up Workflow call)". Fan-out multiplies token usage, and neither limit spans the whole session.